Seeing a day's artifact creation by both content type and sharing status takes no extra parameters on the Claude API's beta `GET /v1/organizations/analytics/artifacts` endpoint: the organization's results already arrive along those two dimensions. To split them by product, by individual member or by RBAC group, a caller sends `group_by[]`; to narrow what is counted, a caller sends `filter[]`. The underlying result that both parameters act on is Get Artifact Activity's (`artifact_type`, `is_shared`) cube.

```text
group_by[]=user_id
filter[]=product:claude_code
```